# GitHub or GitLab in Claude Tag: which setup applies

Claude Tag can be given access to both GitHub and GitLab, and the two are configured differently. Start from where the code is hosted and what Claude has to do with it.

**The code is on GitHub.** Access goes through the GitHub App path, a separate procedure from the GitLab one. GitHub is also the route when a repository has to be cloned into the session workspace.

**The code is on GitLab SaaS.** No Claude app gets installed in GitLab. You create a GitLab user for Claude, generate its personal access token, and add that token as a connector, which is an entry on the **Claude's connectors** tab. The **Connect GitLab** form already has `gitlab.com` preset under **Allowed websites**, so no hostname needs entering.

**The code is on a self-managed GitLab instance.** The token approach is the same, but the preset covers GitLab SaaS, so you add your instance's hostname to **Allowed websites** yourself. The instance must be reachable from the public internet.

One limit holds for both GitLab cases. The connector is API-only: Claude can read repository contents, manage issues, review and comment on merge requests, and check pipeline status, but cloning a private project or pushing to any project over HTTPS fails, because the token authenticates API requests and not git.

After adding a GitLab token, confirm the result in the admin settings. GitLab should be present on the **Claude's connectors** tab, and its page should show the token in the **Access from** table, with **Used at** naming the places it covers.